Your bucket and your key can both apply to the same data on Claude Platform. In one beta setup, Anthropic writes a workspace's Sealed Safety Data to storage that you own. Attach a customer-managed encryption key (CMEK) to the workspace, and the data reaches your bucket already encrypted under your key. The feature that works this way is Enterprise Frontier Safeguards (EFS).